# Two positions on a travel-booking agent's silent seconds

A travel-booking agent on the Claude API thinks, calls a search tool several times, and then writes an itinerary. Users complained about staring at an empty screen. Two engineers proposed different settings for `display`, the field on the thinking configuration that controls what streams while the model thinks.

**Ines: stream progress notes.** Some Claude models write short notes between tool calls, and `display` can stream them. This is the option suited to an agent UI, where there are many tool calls to narrate. Ines conceded two points. Not every model writes such notes, so support had to be confirmed for the model in use. And showing something earlier is not automatically free: a display setting can make the itinerary itself arrive later, so any improvement in first-visible time would need checking against time to first text and time to finish.

**Tomas: stream nothing readable and fill the screen ourselves.** With nothing readable streamed, the final text can start sooner. Tomas was careful about the claim: the thinking still runs in full, and only the text after it may begin earlier. To cover the silence he would use the application rather than the API, with a status line naming the current tool. For the planned voice version, the equivalent would be a short spoken holding phrase when a tool call starts.

**Where they agreed.** The gap can be filled from the API through `display` or from the application, and both routes are legitimate. They built both variants, timed each on first-visible time with time to first text and time to finish alongside, and ran the eval on each before choosing.